Working on access to justice in East Africa, a program officer at a foundation hears about an Indian service that lets litigants check their cases by chat, and asks whether it might reach her region. The service is the national WhatsApp helpline from Adalat AI, a legal-tech nonprofit that builds justice technology for courts across India and the Global South and uses Claude to summarize and translate court orders. Anthropic's Adalat AI case study reports that the Adalat AI team was already in conversations about expanding to three African countries: Ghana, Kenya, and Zambia. These were conversations, and the case study describes no launch or date in any of them. For the program officer, Kenya and Zambia appear on that list alongside Ghana.